**Lumped hours in the backflush check**

A lumped hours figure is an operation actuals value with no split between setup and run time. In the backflush check of the Claude for Manufacturing plugin's `data-consolidate` skill, which tests whether booked hours were posted from a standard, such a figure cannot be checked against a routing's run standard. The skill has Claude state that limitation in the row's `confidence_reason` field and leave the row marked `recorded`.